For Claude and the user to open files returned by a managed MCP server's tools, Claude Desktop on 3P (third-party) has to save them. Since 19.28495.0 a boolean allows that for `http` entries in `managedMcpServers`, accepting files from two origins only: the host of the server, and hosts that `allowedEgressHosts` lets sessions reach. Because the server picks the files that Claude then reads, a hostile one could conceal instructions inside. The app labels the setting "Allow file downloads from managed MCP servers", and its key is `mcpFileDownloadsEnabled`.